Where a Claude request runs determines whether its refusal can lead to a discounted retry. A refusal that comes out of batch processing carries no credit token, and a retry submitted as part of a batch can't spend one. Work that runs on Managed Agents has no access to the discount either. The discount in question is fallback credit, a beta limited to the Messages API on select models and enabled with the `fallback-credit-2026-07-01` header.